**data-consolidate: Step 1, Discover**

The data-consolidate skill in the Claude for Manufacturing plugin joins a plant's scheduled exports and connector data into one working dataset. Its workflow opens with Step 1, Discover, in which Claude is told to read the configured export folder, identify each file by its name pattern and header signature, and say what each file was identified as. Any file that cannot be identified is named and set aside. The skill rules out skipping such a file silently, guessing what it is, or parsing it hopefully.